# Change request: apply the EFS storage Terraform file in AWS

**Purpose.** Enterprise Frontier Safeguards (EFS), a beta offering on Claude Platform, can keep a workspace's Sealed Safety Data in an Amazon S3 bucket that we own. This change creates the bucket, its KMS key and its IAM roles from the Terraform file supplied by the Claude Console's **Connect storage** dialog.

**Preconditions**

- Terraform is at 1.5 or later, and the AWS provider is at version 5 or 6.
- The file sits unedited in a folder that was empty. Terraform loads every `.tf` file in a folder, so a stray one would join the apply.
- The terminal points at the AWS account meant for the bucket, confirmed with:

```bash
aws sts get-caller-identity
```

- The region is the one we typed into the dialog, `eu-west-1`. If the file's header names another region, the dialog's entry still wins.

**Execution.** From that folder, the operator runs the dialog's commands, which already hold our values, and reads the plan before typing `yes`.

**Abort condition.** If this first plan lists anything to destroy, the operator stops.

**Evidence of success.** The run ends with `Apply complete!`, and its outputs include the bucket's name, its region and the key's ARN.

**Follow-up obligations**

- Every later apply gets the same plan review before `yes`.
- The whole folder is preserved, including `terraform.tfstate`, `.terraform/` and `.terraform.lock.hcl`. The file contains no backend block, so the state exists in this folder.

**Known risk.** If the state is lost, the next apply fails at the bucket. Recovery means restoring the state or running `terraform import` for the resources.